`cache_control` is the marker that places prompt caching in a Claude API request. Its placement should come from a deliberate design and should not be improvised. The layout puts static content first and whatever varies after it, so that the unchanging part forms the cached prefix. Rearranging a prompt into this order is itself a change to the prompt, which means the new version needs validation on an eval.